**Q: My workflow run in the Agent SDK went really well and I'd love to see the plan Claude came up with. Is that code saved anywhere, or does it vanish when the run ends?**

A: It's saved. For a Claude Code dynamic workflow, the runtime writes the JavaScript orchestration script to a file under your session's directory in `~/.claude/projects/`. It also includes that file's path in the result of the Workflow tool, the tool Claude calls to launch the workflow. Your Python Agent SDK code can capture the path while streaming and read the script once the run is over:

```python
print(Path(script_path).read_text())
```

Here `script_path` is the path you took from the tool result. Because the script is an ordinary file, you can read it, edit it, save it and re-run it.